**Q: I created a shared cloud environment for Claude Code, so that's automatically our organization's default now, correct?**

No. Choosing the organization's default is a separate step from creating a shared environment or sharing a personal one. On Team and Enterprise plans, an Owner makes that choice at claude.ai/admin-settings/claude-code by selecting the environment in the **Default environment** list. That is a different place from the **Cloud environments** page, where Owners create, edit and archive shared environments.

Once set, the organization default fills the environment selection in the Desktop app, the mobile app and at claude.ai/code for members who haven't picked an environment themselves. Threads in a project use the environment set in the project's settings instead.